**Q: Surely some CI job pushes new entries to the public claude-code-playground repo on a schedule?**

No. The README of anthropics/claude-code-playground rules this out: no CI job, bot, webhook or scheduled task ever publishes entries to the public repository. In its words, "CI only checks; it never publishes." The public repository has just two pieces of automation. One is Dependabot, whose job there is to keep the pinned GitHub Actions current, and the other is the CLA check. New entries arrive only when a maintainer exports them by hand from the private source repository and pushes them personally.